**Does `API_TIMEOUT_MS=0` in Claude Code mean no request ever times out?**

Not quite. `API_TIMEOUT_MS` is the time in milliseconds that an API request attempt has to receive its response headers. Setting it to `0` removes that limit, and doing so requires Claude Code v2.1.305 or later. One timeout survives: in a local session, a non-streaming attempt still times out after 300 seconds when the value is `0`.

A positive value works differently for non-streaming requests, because each attempt then has to finish completely within the time you set. If you want a non-streaming attempt in a local session to have more than 300 seconds, choose a larger positive number such as `1200000` instead of `0`.